**OpenTelemetry export settings in SSH remote sessions**

`otlpEndpoint`, `otlpProtocol`, `otlpHeaders`, `otlpResourceAttributes`, and `otlpContentCapture` are the OpenTelemetry export settings that Claude Desktop passes to the host of an SSH remote session, where Claude Code runs. The exception is a collector whose address is `localhost` on the user's device: in that case the settings don't reach the host. A remote session reports under the same `service.name` that local Code sessions use.